Context editing, the Claude Developer Platform capability that automatically clears stale tool calls and results as token limits approach, was tested in a 100-turn web search evaluation. Anthropic reported on September 29, 2025 that in this evaluation it enabled agents to complete workflows that would otherwise fail due to context exhaustion. It did so while reducing token consumption by 84%.